**Q: Full deploy order for riv2025-long-horizon-coding-agent-demo?**

Anthropic's archived re:Invent 2025 coding agent demo, which is no longer maintained, documents five steps in its CLAUDE.md:

1. `make deploy-infra` deploys the AWS CDK infrastructure, if the stack's resources changed.
2. Build the Docker image and push it to ECR, the AWS container registry.
3. `make update-runtime-env` updates the runtime environment variables. This step is optional and applies if they changed.
4. `make reset` clears agent state for a fresh run.
5. `make launch` starts a new session.

Instead of running the last command, you can let the `issue-poller.yml` workflow trigger a session. That GitHub Actions workflow runs every 5 minutes, finds approved issues and triggers the agent builder.